Marisa runs operations at a small venture firm. Her firm keeps its records in Hanover Park, and she wants to ask Claude about those records instead of exporting spreadsheets and pasting numbers into a chat window.

The Claude marketplace lists a plugin for this, called Hanover Park. It connects Claude with a user's data in Hanover Park. The listing sums up its purpose in one line: "Run your investment firm in real-time with access to portfolio, accounting, performance and LP data." Those four kinds of data match what Marisa handles each week: the companies the firm holds, the books, how the funds are doing, and the LPs (limited partners) who invest in them.

To set it up, she goes to the Hanover Park page in the Claude marketplace and selects "Add to Claude."